`AnthropicClientExtensionsTestsBase` is the shared base test class for the MEAI adapters in `anthropic-sdk-csharp`, the repository of Anthropic's official C# SDK. The `CLAUDE.md` contributor guide says MEAI adapter tests go in this class so that they run against both adapters. The classes derived from it hold only flavour-specific cases, meaning tests that apply to one adapter and not the other.